Suppose a Claude API tool loop sets `budget_tokens`, sends the `interleaved-thinking-2025-05-14` beta, and still shows no thinking after tool results. One thing to check is the model. If the requests go to Claude Opus 4.6, the beta has no effect, since that model ignores it. The feature that delivers thinking between tool calls on Claude Opus 4.6 is adaptive thinking.